Anthropic's financial services guide to building autonomous AI agents covers four topics. It explains how financial services organizations use autonomous agents for fraud detection, customer service and more. It gives step-by-step blueprints for building agents with Claude in Amazon Bedrock that work within an institution's existing systems. It sets out realistic timelines and team structures, and it tells stories from Verisk and NBIM.